**Agent attributes on `anthropic.session.turn`**

`anthropic.session.turn` is the OpenTelemetry span that the Claude API emits for one turn of a Managed Agents session, meaning the work an agent does on a session thread for one trigger. Its `gen_ai.operation.name` is `invoke_agent`. Four string attributes describe the agent that runs the turn's thread: `gen_ai.agent.id` (its ID), `gen_ai.agent.name` (its name), `gen_ai.agent.description` (its description) and `gen_ai.request.model` (its model). The description attribute is missing if the agent has no description. Advisor threads differ: they omit the ID and description, use the name `anthropic.advisor`, and report the advisor's model.